Shopify AI Toolkit is a plugin made by Shopify and listed in the plugin marketplace on claude.com. It provides 18 development skills, all of them aimed at building on the Shopify platform. The plugin's marketplace page is at https://claude.com/marketplace/plugins/shopify-ai-toolkit, and that listing describes the toolkit as Shopify's own.